# Who reviews actions in Auto mode: Claude Desktop on 3P

Auto mode is the mode in which a safety classifier reviews Claude's actions and blocks the ones it judges risky. In Claude Desktop on 3P, that review has two possible sources, and they are tried in order.

The model provider comes first. A session asks the organization's provider for a review, except on a gateway where server-side Auto mode checks are off. Claude Code's built-in safety check is the second source, and it takes over when the provider doesn't review the session.

By default the built-in check runs on Claude Sonnet 5, although some sessions use a different model. It requests the model by Claude Code's ID for Sonnet 5, such as `claude-sonnet-5` on a gateway, or `us.anthropic.claude-sonnet-5` with the region's prefix on Amazon Bedrock. Two situations can move the check onto the session's own model: an `inferenceModels` list that lacks that exact ID, and a failure of the check's first request in the session.

An administrator who wants the check to stay on one model sets `autoModeClassifierModel` to a model that the provider serves, such as Claude Sonnet 5. The key covers tasks and Code sessions and has no influence on the provider's own reviews. A weaker model may allow actions that the default would block.

The built-in check ends for all organizations, and choosing a model doesn't bring it back once it has ended. After that point, Claude Desktop 19.9903.1 or later gives `autoModeClassifierModel` no effect and asks the provider for the review even where server-side Auto mode checks are off. Remove the key once the check has ended and every device is updated.